# Recipe: Building an After-the-Fact Run Report in Python

You need a report on a finished workflow run in Claude Managed Agents (beta), and your client wasn't connected while it ran. A workflow run executes a program, written by the agent, that runs other agents in their own session threads.

No webhook fired, because run events don't trigger webhooks. They were sent on the session's event stream (the primary thread's stream), and listing the session's events returns them as well. The function below works on that list, with each event as a JSON dictionary.

```python
def report(events, run_id):
    mine = [e for e in events if e.get("workflow_run_id") == run_id]
    created = next(e for e in mine if e["type"] == "workflow_run.created")
    names = {p["id"]: p["name"] for p in created["phases"]}
    threads = {e["session_thread_id"] for e in mine
               if e["type"] == "session.thread_created"}
    closed = {e["phase_started_id"] for e in mine
              if e["type"] == "workflow_run.phase_ended"}
    phases = [(names.get(e["workflow_run_phase_id"]), e["id"] in closed)
              for e in mine if e["type"] == "workflow_run.phase_started"]
    return threads, phases
```

**Threads.** A thread belongs to a run if its `session.thread_created` event had that run's `workflow_run_id`. Status events from those threads share the session's stream and identify the thread by `session_thread_id`.

**Phases.** Neither `workflow_run.phase_started` nor `workflow_run.phase_ended` holds the phase's name, so the code resolves `workflow_run_phase_id` against `phases`. An end event points to its start event through `phase_started_id`. Report such a phase as closed, since the end event is silent on whether the work completed, and the run's own end can close a phase that was still open.

**Failures.** A `result` of `{"type": "completed"}` tells you that the workflow finished running and nothing about whether the work passed. Threads can have failed or not been created. Read the events of every thread in `threads` to locate failed work.